The `build-zoom-video-sdk-app` skill, the Zoom Video SDK reference in the partner-built Zoom plugin of Anthropic's knowledge-work-plugins GitHub repository, names three prerequisites. The developer needs Zoom Video SDK credentials obtained from the Zoom Marketplace, an SDK Key and Secret, and a web development environment in which to build the custom video application.